The usage endpoint of Claude Platform's legacy Usage and Cost API takes its time range and bucket width as query parameters: `starting_at`, `ending_at` and `bucket_width`. This cURL request returns daily usage for January 8 to January 15, 2025, for a Claude Console organization, authenticated with an Admin API key in `x-api-key`:

```bash
curl "https://api.anthropic.com/v1/organizations/usage_report/messages?\
starting_at=2025-01-08T00:00:00Z&\
ending_at=2025-01-15T00:00:00Z&\
bucket_width=1d" \
  -H "anthropic-version: 2026-10-21" \
  -H "x-api-key: $ANTHROPIC_ADMIN_KEY"
```